`subbly-customers-and-orders` looks up and manages customers, orders and billing for a store on the Subbly ecommerce platform. It is a component of the Subbly Ecommerce Toolkit plugin, listed in the Claude marketplace. Its description covers finding a customer and editing that customer's details, tags, consent, notes, saved addresses, pickup contacts and payment methods. Giving or removing store credit is also part of its scope.